A first-year graduate student asks Claude to clean up her single-cell dataset and gives no special instructions about how. The single-cell-rna-qc skill, part of the Bio-Research plugin in Anthropic's knowledge-work-plugins repository, offers two ways to do quality control (QC). Approach 1 is a complete pipeline in one script, `scripts/qc_analysis.py`. Approach 2 is a set of modular building blocks imported from `scripts/qc_core.py` and `scripts/qc_plotting.py`. The skill tells Claude to use Approach 1 by default, and to depart from it only when the user has specific custom requirements or explicitly requests non-standard filtering logic. Because the student asked for neither, her request calls for the complete pipeline. Had she asked to filter one cell type differently from the others, the modular functions of Approach 2 would have been the fit.